"There was no eval." That was the reply when Anthropic asked whether League had compared Claude with its existing tools before adopting it. The December release of Opus 4.5 convinced the healthcare software company that it needed the model, so it committed to a minimum spend and then exceeded that amount very quickly. The account comes from Signy Roland, League's AVP of AI Transformation.